The lesson reflection in "Discernment for user experience", part of Claude Academy's "AI Fluency for Builders" course, poses two questions to builders. The first concerns the design spec they wrote: how much of it describes what the interface does versus how it should feel to use? The second comes after running the accessibility check: did they build with accessibility in mind from the start, or add it at the end?